# Decision Guide: Retrieve API Key Endpoint or the Claude Console?

Anthropic offers both a Claude Console page for API keys and an Admin API endpoint called Retrieve API Key. The right choice depends on what you are trying to do.

**You want to see your own API keys.** Go to the API keys page in the Claude Console, which is the place for viewing the keys that belong to you.

**You want to create an API key for yourself.** Use the same Console page. Retrieve API Key is a `GET` lookup that returns information about a key.

**You are writing code that manages your organization's keys, and you have a key's ID.** Call `GET /v1/organizations/api_keys/{api_key_id}`. The endpoint is intended for programmatic key management, and each call returns information about one key in your organization, found by its ID.

**Your script needs the scope recorded for a key.** The endpoint fits this need as well. Its example response includes a `scope` object:

```json
{
  "type": "workspace",
  "workspace_id": "wrkspc_01AbCdEfGhJkLmNpQrStUvWx"
}
```

**You need the key's secret value.** Retrieve API Key cannot supply it, since the endpoint never returns the secret. The closest thing in the example response is `partial_key_hint`, an abbreviated string such as `sk-ant-api03-R2D...igAA`.

**You have no Admin API key.** The endpoint is part of the Admin API and requires an Admin API key, so you need that credential before the programmatic route is open to you.